**I assumed every Claude Managed Agents resource could be archived instead of deleted. Vaults worked, but I see no archive for memories. What's the pattern?**

It depends on the resource. In the Claude Managed Agents SDKs (beta), five resources support both `delete` and `archive`: Environments, Sessions, Vaults, Credentials and Memory Stores. Four are `delete`-only: Session Resources, Files, Skills and Memories. So a memory store can be archived or deleted, while an individual memory inside it can only be deleted, with `client.beta.memory_stores.memories.delete` in Python and TypeScript. A session can likewise be archived, but a resource attached to it is removed with `client.beta.sessions.resources.delete`. Two other cases differ again: Agents and Session Threads are `archive`-only, and Memory Versions have neither method, only `redact`.